A declaration in `tools` is all that certain Claude API tools ask of the developer. Once the tool is declared, Claude takes care of the remaining steps, and the work of running code, searching the web or retrieving a URL happens wholly on Anthropic's infrastructure. The developer's application executes nothing for these calls. Anthropic-provided tools that operate this way are labeled server-side, a category that includes code execution, web search and web fetch.